An agent identifier such as `agent_011CZkYqphY8vELVzwCUpqiQ` and a version number such as `1` appear together in the example response to `POST /v1/deployments/{deployment_id}/run`, the Claude API's beta Run Deployment Now endpoint. They are stored under `id` and `version`, next to a `type` of `"agent"`, inside the nested object called `agent`:

```json
"agent": {"id": "agent_011CZkYqphY8vELVzwCUpqiQ", "type": "agent", "version": 1}
```